For work on authentic user-generated content video ads, usually shortened to UGC video ads, the Claude marketplace on claude.com lists a plugin with 17 practical skills. It supplies instructions only, so it does not itself publish ads, record footage or generate media. The name of this plugin is UGC Video Ads Skills - Automations.app.